**The Claude Code copy that our SSH host's launcher runs is a little behind. How old can it be for Claude Desktop on 3P?**

That depends on the Claude Desktop version. Versions 20.3155.0 to 20.12914.0 accept up to 13 patch releases earlier than the one they pass. They pass 2.1.358, so their range is 2.1.345 to 2.1.388. A later Claude Desktop version can go back to 10.

From 19.28495.1 and before 20.3155.0, the allowance is up to 10 patch releases earlier, with nothing before 2.1.341. One that passes 2.1.355 accepts 2.1.345 to 2.1.385.

The upper ends reflect the 30 later patch releases accepted. Devices with `sshHostProgramsPreinstalled` set to `true`, or configured from the Enterprise Admin Console, accept only the version passed.